**Q: If I give Claude Cowork a job on my files, doesn't it just start editing right away with no chance for me to see what it intends to do?**

You do get that chance. When you delegate a task in Claude Cowork, you can review Claude's plan before Claude makes changes on your machine. This matters because Claude Cowork works directly with files on your computer, along with your connected tools and your browser, so its actions happen on your own system. Reviewing the plan is counted among the basics of using Claude Cowork, alongside setting up folder access and connectors and delegating the task itself.